# Evaluation Plan: Benchmarking Current Claude Models Against a Claude Sonnet 5 Baseline

**Goal.** Compare four current models with the legacy Claude Sonnet 5 on an internal set of code-explanation prompts, using the Claude API.

**Held constant.** Claude Fable 5.2, Claude Opus 5.6, Claude Sonnet 5.6, and Claude Haiku 5.5 each offer the baseline's 1M-token context window and 128K-token maximum output on the synchronous Messages API. The same prompts fit every candidate.

**Confound: default effort.** The `effort` parameter steers thinking depth. Left unset, it is `high` on Claude Sonnet 5 and Claude Fable 5.2, and `medium` on Claude Opus 5.6, Claude Sonnet 5.6, and Claude Haiku 5.5. Each run records its effort level so that results at different levels are not mixed.

**Thinking mode.** All five models use adaptive thinking, where the model chooses how much to think. It is always on for Claude Fable 5.2, Claude Opus 5.6, and Claude Sonnet 5.6; Claude Haiku 5.5 and the baseline are adaptive without that designation. The plan has no sweep over `budget_tokens`, since that setting belongs to extended thinking, the manual mode on earlier models.

**Cost inputs.** Base prices per million tokens, input then output:

- Claude Haiku 5.5: from $0.10 / $0.50
- Claude Sonnet 5.6: $2 / $10
- Claude Opus 5.6: $4 / $20
- Claude Fable 5.2: $8 / $40

**Closest pairing.** Claude Sonnet 5.6 costs the same $2 / $10 as the baseline and has the same limits. It differs in its `medium` default effort, its always-on thinking, and a knowledge cutoff of October 2026 instead of January 2026. Prompts about recent library releases are scored separately because of that gap.